**Decision guide: reading Claude Code notices and warnings**

Some Claude Code messages describe a temporary condition, and others call for action. Match what you see to a case below.

**The transcript notes a model switch after an availability error, and you configured `--fallback-model`.** The fallback model, a substitute for the one you chose, handled that single turn. The takeover doesn't extend beyond it. Don't expect `/model` to reflect the event, because the transcript notice is where it appears.

**The transcript notes a model switch for a flagged category.** This is automatic model fallback, which exists on Fable models, Opus 5.5, Sonnet 5.5, and Opus 5. It moves the session itself to that category's fallback model, and it does so only when the category has one. Run `/model` to see which model you are now on.

**stderr shows a line beginning `Make this change again later:` and saying that `.claude.json` could not be updated.** Something you just did, such as signing in or answering a trust prompt, wasn't written to `~/.claude.json` and applies to this session only. Redo it in a later session, for instance by running `/login` or answering the prompt a second time.

**Claude warns about a suspected prompt injection, or refuses a request because of one.** Look at the text that the warning names. If it is context that Claude Code adds to the conversation automatically, and not file or web content, update from your shell and retry:

```text
claude update
```

Should the warning come back after the update, report it instead of pasting the flagged content into the prompt. Before v2.1.201, Sonnet 5 refused some requests in this way.